A memory version, in Anthropic's beta API for memory stores, is the record of a change to a memory. Every change to a memory adds one version. An update counts only if it changes something: when a memory is updated and nothing changes, that memory does not get a new version.